A data analyst at an exchange with a very large set of balances finds that the field holding the ledger-versus-chain difference keeps timing out. She needs the same number from somewhere steadier.

According to the `tres-recon-gaps` skill in the TRES Finance plugin for Claude Code, two TRES Finance queries expose that number. The `reconciliation` query takes an `endDate` parameter and returns `gap` with basic balance fields. The `assetBalance` query returns `historicalBalance`, `reconciliation` and `fiatValue { value, unitPrice }`, and its `reconciliation` field holds the same value as `gap`.

When the `gap` field times out on large datasets, the skill says to use `assetBalance.reconciliation` instead, describing it as the same value and more reliable. The skill also prefers `assetBalance` for enriched data, and it multiplies that query's `reconciliation` value by `fiatValue.unitPrice` to compute each row's fiat gap.